**M365 MCP Server for Claude: approving every requested permission**

**M365 MCP Server for Claude** is one of the two apps behind Claude's Microsoft 365 connector. A Microsoft Entra Global Administrator approves every permission the connector requests by opening its admin consent link and accepting, with `YOUR_TENANT_ID` replaced by the Directory (tenant) ID:

```text
https://login.microsoftonline.com/YOUR_TENANT_ID/adminconsent?client_id=07c030f6-5743-41b7-ba00-0a6e85f37c17
```

Selecting **Grant admin consent** on the app's **Permissions** page in the Entra admin center approves the same list. For a narrower approval, limited to what the organization's tools need, an Owner on a Team or Enterprise plan runs the permission check (**Test permissions**) from Claude.